**Q: Can you give me a concrete picture of one agent turning into several over time?**

Contract review is the illustration that Anthropic's "Building Effective AI Agents" guide uses. Such a system might start as a single agent using legal skills. As complexity grows, it could evolve into a multi-agent system with separate agents for three jobs: contract analysis, risk assessment and compliance checking. Each of those agents would have its own specialized Skills, which supply deep domain expertise.

The guide presents this as a hypothetical example of its advice on domain expertise: one agent with Skills for a single domain with established workflows, and multiple agents with Skills when distinct domains require coordination.